Two services at a résumé editing company fetch the same user profile from the Claude API and get different JSON. The newer service sees whether the user is restricted. The older one sees no such fields, and its attempt to list only banned users fails with a `400`.

The difference is in the older service's shared request wrapper, which still sends this header:

```
anthropic-beta: user-profiles-2026-09-04
```

In any request whose `anthropic-beta` header has `user-profiles-2026-09-04` or an earlier user profiles beta, responses leave out `enforcement_status` (the summary of a profile's restrictions and bans) and `enforcement_actions` (its open actions). In such a request, the `enforcement_status[]` list filter returns a `400`.

Removing that beta from the requests brings the fields back. A missing field under the old beta therefore doesn't mean the user is unrestricted.